The Cloze MCP Server offers six tools that sit outside its two prefixed groups, the seven person tools (named `person_` plus an ending) and the seven project tools (named `project_` plus an ending). These six are `about_me`, `add_note`, `add_todo`, `full_content`, `save_draft` and `timeline`. They appear alongside the others in the Cloze MCP listing in the Claude Marketplace.